**When a job can't wait and Claude has to assume something under the proposal-builder skill in Anthropic's Small Business plugin, that assumption stays in an internal note for me, correct?**

No, it goes where the customer can read it. When the job needs to move, the proposal-builder skill tells Claude to assume in writing, and the assumption belongs in the proposal itself, in the customer-visible text. The skill's sample wording is:

```
This quote assumes roof access by existing ladder. If a crane or lift is
required, add USD 1,800.
```

The first sentence states what the quote takes for granted, which is roof access by existing ladder. The second names the added price that applies if a crane or lift turns out to be required.